# Buying Too Little and Buying Too Much: Four inventory-planner Gotchas Compared

The gotchas reference for the inventory-planner skill, in Anthropic's small-business plugin, covers mistakes that "stock out a bestseller or bury cash in a pallet." Velocity here means units sold per day.

| Mistake | Direction | Why it goes wrong |
|---|---|---|
| Counting a stockout (an empty shelf) as zero demand | Too little | The zero-sales days lower velocity, so the next order shrinks and runs out sooner. |
| Ordering into a one-week spike | Too much | A single bulk order makes an ordinary item look like a runaway for seven days. |
| Reordering a zero-velocity item | Too much | A reorder point set years ago in an ERP such as NetSuite still says to buy. |
| Forgetting stock already on order | Too much | The same item is ordered twice, three weeks apart. |

The underbuying error is the one the reference ranks as the most damaging in the whole skill. It is self-reinforcing, since the item ran out in the first place because it sells.

Each overbuying error has its own remedy. With a spike, 60 days of cover sized on the inflated rate is a pallet the owner will look at for a year. If the 7-day rate far exceeds the 28-day rate and the orders show one large sale, the skill treats it as a job rather than a trend, sizes on the 28-day rate, and notes the sale in case that customer comes back.

Zero sales in 28 days means stop buying. The skill has Claude call the stored reorder point stale, recommend no reorder, state the units and dollars tied up, and suggest clearing them.

The double-buy usually follows a stockout scare. The fix subtracts on-hand and inbound units from the target, rounds up to full cases, and asks the owner to say if the inbound number is wrong.